`compact_20260112` is the edit behind threshold compaction (beta) on the Claude API, and a message thread returns a 400 error for two mistakes involving it. One is sending a `compaction` block in a request that lacks the edit. The other is sending the edit to a model without threshold compaction support, such as Claude Opus 4.5, Claude Sonnet 4.5, or Claude Haiku 4.5. The form that threads accept looks like this:

```json
"context_management": {
  "edits": [{ "type": "compact_20260112", "pause_after_compaction": true }]
}
```